**Is it cheaper to keep one long Claude Code session open all day?**

*I never clear anything, because I assumed starting over wastes tokens and I'd lose the old conversation anyway.*

When you move on to unrelated work, staying in the old session costs you. Stale context wastes tokens on every message that follows. Run `/clear` to start fresh whenever the next task has nothing to do with the last one.

Clearing doesn't have to mean losing the earlier work. In the terminal, you can give `/clear` a name, which labels the session you are leaving, and later use `/resume` to go back to it:

```text
/clear auth-refactor
/resume
```

Here `auth-refactor` is the name attached to the session being left, following the form `/clear <name>`.